**Q: I ran `/fast` in Claude Code and now there's a little lightning symbol by my prompt, and my model seems to have changed. Is that normal?**

Both are expected. Enabling fast mode, the high-speed configuration that costs more per token, shows the confirmation "Fast mode ON", and the small `↯` icon stays next to the prompt for as long as fast mode is active.

The model change happens on the Anthropic API when you start from a model that lacks fast mode. From most such models, Claude Code moves you to Opus 5.5 by default so that fast mode can run.